**What happens when an approval is sent twice**

A script that retries an approval of a member's request for a higher usage credit cap won't get a second success if the first call went through. The same failure occurs when trying to approve a request that someone has denied. In both situations the Claude Enterprise Admin API (public beta, Enterprise plans with usage credits turned on) responds to the `/approve` action on `spend_limit_increase_requests` with status 400 and the text "spend limit increase request is already resolved".